An old internal snippet is circulating at a subtitle-timing startup. It lets the agent's file tools open anything on the machine with a single switch, and a new hire pastes it in so the agent can reach video transcripts under `/data/transcripts`. The code raises an error instead of starting.

The switch is `unrestricted_paths`, a former option of `AgentToolContext` in the SDK for self-hosted Claude Managed Agents. It is no longer accepted, and passing it raises. The replacement is to name the directories: add `/data/transcripts` to `allowed_roots` (`allowedRoots` in TypeScript, `AllowedRoots` in Go). The `read`, `write`, `edit`, `glob` and `grep` tools can then reach the working directory plus that folder. If the transcripts must not change, listing them in `read_only_roots` makes `write` and `edit` refuse them. Neither list constrains `bash`. The `ant beta:worker poll` command separately still lists an `--unrestricted-paths` flag.